While reading transcripts from a property management assistant, a developer notices that Claude sometimes issues a shell command to open an instruction file before handling a tenant's uploaded lease PDF, and skips that step in other chats. He wonders whether something is misconfigured.

This is how Agent Skills on Claude Platform are triggered. A Skill is a directory with a `SKILL.md` file, whose frontmatter includes a description. When a request matches that description, Claude reads `SKILL.md` from the filesystem using bash. For a custom Skill named `pdf-processing`, the call looks like this:

```bash
cat pdf-processing/SKILL.md
```

The body of `SKILL.md` enters the context window at that moment and no earlier. A chat about parking permits doesn't match a PDF Skill's description, so the read doesn't happen and the instructions stay out of context.